Mistakes that stock out a bestseller or bury cash in a pallet are collected in `reference/gotchas.md`. How to structure a purchase order and draft a vendor email is in `reference/po_drafting.md`, and the question of when to adjust for season versus ask the owner is in `reference/seasonality.md`. The 7/28-day velocity math, distortion handling and reorder sizing live in `reference/velocity_and_reorder.md`, while the required fields and the Shopify, Square, NetSuite and CSV paths are in `reference/data_sources.md`. Together these five files support inventory-planner, a skill in Anthropic's small-business plugin.